An out-of-memory kill takes down a CAD drawing-review service just after it sends a request to renew an engineering firm's Claude credentials. On restart, it finds the old token in storage with no sign that it was ever sent.

Anthropic's full refresh sample for Linked billing (Claude Platform OAuth, beta) closes this gap. Before the refresh token leaves the process, the sample marks the stored tokens `on_hold` in Python (`onHold` in TypeScript, Java and PHP; `OnHold` in C# and Go), so a crash can't lead to a second send. This matters because a replaced token that reaches `auth.claude.com` after 30 seconds ends the connection. The sample also holds a per-customer lock from reading the stored tokens until the new ones are stored. When only the write to the secret store fails, it repeats the write and doesn't refresh again.